A newsroom developer has deployed Claude Opus 5.6 on Azure's Foundry portal for a headline-suggestion tool and wants a quick Python check that the key works. Claude in Microsoft Foundry is reached through the `AnthropicFoundry` client in the `anthropic` package, installed with `pip install -U "anthropic"`.

```python
import os
from anthropic import AnthropicFoundry

client = AnthropicFoundry(
    api_key=os.environ.get("ANTHROPIC_FOUNDRY_API_KEY"),
    resource="example-resource",  # your resource name
)

message = client.messages.create(
    model="claude-opus-5-6",
    max_tokens=1024,
    messages=[{"role": "user", "content": "Hello!"}],
)
print(message.content)
```

The API key comes from an environment variable, and `example-resource` is replaced with the newsroom's Foundry resource name. The `model` value is the deployment name. It equals the model ID `claude-opus-5-6` by default; a deployment created with a custom name is called by that name instead.